**File store and secret manager: storage beside the database**

The file store and the secret manager each hold one kind of self-hosted Claude Managed Agents data outside the server's database. The file store, a bucket or a directory, receives file contents when you turn on the Files API, and the database records each file's name, size, and owner. A secret manager, if you configure one, receives the secret of every new vault credential. It doesn't take over existing secrets, so any that the server stored earlier stay in the database.